A $500.00 spend cap appears in the Claude platform's organization API as the string "50000", because the value is counted in cents, the minor unit of USD. Other currencies likewise use their minor unit, and the string always holds a non-negative integer. When no numeric cap has been configured at a given scope, the value is `null` instead, and the effective report is the place to check whether a limit applies anyway. The field that carries this value is `amount` on the `SpendLimit` object, and its unit comes from the `currency` field.